Analyzing trends, comparing markets and consumer groups, and layering outside insights with a team's internal data are the tasks that one Claude Marketplace listing says its plugin supports. The internal data in question is whatever is available in the user's AI environment. The same listing promises answers that are direct and on demand, "without waiting for manual data pulls." The plugin making these claims is Morning Consult.